**Why a cited answer arrives in pieces**

One sentence of an answer may span more than one block when `claude-opus-5-6`, or another supported model, cites content you passed to the Messages API as `search_result` blocks. For example, the phrase "To set this up from scratch, you'll need to " can be a `text` block with no attribution, while the steps that follow form a separate block tied to a quickstart guide. Display code should therefore walk through every block in `content` and not assume each one is attributed. The blocks built on a search result are those holding a `citations` array.